**Learning when a Zoom cloud recording changes state on Windows**

An application built on the Zoom Video SDK for Windows hears about cloud recording status changes through its delegate. The SDK supplies the status together with a consent handler pointer. The Zoom plugin's example in anthropics/knowledge-work-plugins forwards the pair, unchanged, to its `RecordingManager` wrapper with this line:

```cpp
m_recordingManager->OnRecordingStatus(status, handler);
```

That call is the whole body of the override. The callback being overridden is `onCloudRecordingStatus(RecordingStatus status, IZoomVideoSDKRecordingConsentHandler* handler)`.